**Getting an error instead of a model switch in Claude Code on Amazon Bedrock**

Some users would rather see a request fail than have Claude Code continue on a different model after Amazon Bedrock refuses the current one as unavailable to the account. Two changes together produce that result. First, delete any fallback model chain from your configuration, because a configured fallback is where Claude Code goes after such a rejection. Second, set the variable `CLAUDE_CODE_DISABLE_MODEL_ACCESS_FALLBACK=1`.